**I maintain a config file that maps each cloud to the Claude models that accept `output_config.effort`. Can any entries be collapsed into one?**

Yes, three platforms share one Messages API effort list: Claude Models on Google Cloud (Anthropic managed), Claude Models on Google Cloud (Google managed) and Microsoft Foundry (hosted on Anthropic). The shared list has 18 models:

- Claude Fable 5.2, 5.1 and 5
- Claude Mythos 5.2, 5.1 and 5
- Claude Opus 5.6, 5.5, 5, 4.8, 4.7, 4.6 and 4.5
- Claude Sonnet 5.6, 5.5, 5 and 4.6
- Claude Haiku 5.5

Keep Microsoft Foundry (hosted on Azure) as its own entry, because it lists only seven models. Claude Opus 4.5 is deprecated on Anthropic-operated platforms, while partner-operated platforms set their own retirement schedules.